Long-running tasks and multistep plans both got attention in the Claude Code updates of May 28, 2026. For long-running tasks, more users were given access to Auto mode. For work that consists of several agentic steps defined as a plan and then run, Claude Code offered a research preview under the name Workflows.